**Q: I've quoted machined parts for years, and the argument is always which hours to trust. If rfq-to-quote has a routing, actuals and a geometry-based figure, which ranks first?**

The routing does. Step 10 of the `rfq-to-quote` skill, in Anthropic's Claude for Manufacturing plugin, applies what it calls the ladder, an ordering of hour sources, to each operation through the `quote-build` skill. The order is routing, then recorded actuals, then geometry-derived hours, then first principles. Where two sources exist for an operation, the step shows the variance between them. Setup and run are kept apart. The same step also adds capability flags and performs a load check by work center.